To get a legal PDF from a URL into text that Claude can summarize, a Python program can keep the file in memory. The download comes from `requests.get(url)`, and `BytesIO(response.content)` wraps the bytes so that `pypdf` can read them. Two `re.sub` calls follow the extraction, the first for page numbers and the second for surplus whitespace. In this code, `url` holds the address of the PDF.

```python
from io import BytesIO
import re

import pypdf
import requests

response = requests.get(url)
pdf_file = BytesIO(response.content)

reader = pypdf.PdfReader(pdf_file)
text = "\n".join([page.extract_text() for page in reader.pages])
text = re.sub(r"\n\s*\d+\s*\n", "\n", text)
text = re.sub(r"\s+", " ", text)
```